The owner of a bakery has 100 QuickDesign credits left and wants to know how long a clip he can afford from a photo of his shop front. He starts by looking for a per-second rate to multiply.

Sora 2 Image-to-Video (`sora2-i2v`) has no such rate. The QuickDesign skill in anthropics/claude-plugins-community explains that its cost is a duration lookup, a fixed price for each allowed length: 4 seconds costs 40 credits, 8 seconds costs 65 credits and 12 seconds costs 95 credits. The skill calls this "linear-ish" and notes that it is cheaper per second than Seedance 2.0 R2V at 1080p.

With 100 credits, the baker can pay for one 12-second clip at 95 credits or two 4-second clips at 80 credits in total.